**When Claude's guest check in a Slack channel briefly fails**

Before answering in a Slack channel, Claude looks for guest accounts whenever the organization restricts it in channels with guests, which is the default setting. Should that lookup fail for a moment, Claude skips the reply instead of guessing whether guests are present. A second `@Claude` mention normally succeeds, while repeated failures in one channel belong with the admin who manages your Claude account at claude.ai. Claude Tag, Claude's Slack app, reports the failure with a message that begins "Couldn't check this channel just now" and asks you to retry shortly.